Risk detection in self-hosted Claude Managed Agents reviews sessions to see what an agent did, and it can run alongside preventive controls. Permission policies decide each tool call before it runs. Credential vaults keep credentials out of the agent's prompt and sandbox. The egress gateway limits the hosts that sandboxes can reach. You can use any of these together with risk detection.